The definition of the advisor tool, a beta feature of the Claude API, adds about 1,000 prompt tokens to each request. You pay for them even if the executor model running the loop never consults the advisor. With prompt caching, a multi-turn agent loop is charged the cache-read price for the definition after the first request. The overhead therefore weighs most on short, single-request tasks.